**Platform support for the two `multiagent` types**

The `multiagent` field configures delegation for an agent in Claude Managed Agents (beta), and the accepted type depends on the platform. Amazon Bedrock takes only `coordinator`, and advisor models are unavailable there:

```json
{"type": "coordinator", "agents": ["agent_abc123"]}
```

On other platforms, `multiagent_20261001` needs the `managed-agents-2026-04-01` beta header, which the SDK adds automatically on `client.beta.agents.*` and `client.beta.sessions.*` calls. If the API rejects the type, surface the error and leave the beta headers unchanged.